**Q: We already have a federation issuer in our Anthropic organization. I believe I can bring it under Terraform by its ID instead of creating it again. True?**

True. The `anthropic_federation_issuer` resource of the Anthropic Terraform provider, which represents a registered external OIDC identity provider, supports import. Run `terraform import` with the resource address and the issuer's ID, for example:

```shell
terraform import anthropic_federation_issuer.example_federation_issuer '<federation_issuer_id>'
```

Here `anthropic_federation_issuer.example_federation_issuer` is the address of the resource in your configuration, and `<federation_issuer_id>` is a placeholder to replace with the existing issuer's ID. The resource's read-only `id` attribute holds the tagged ID of the federation issuer.